A university IT group built a rollback button for campus plugins, and it shows the same "failed" banner for every refusal. Help-desk staff cannot tell a wrong ID from a blocked build.

The Claude Enterprise Plugins API distinguishes these cases on `POST /v1/organizations/plugins/{plugin_id}`, the call that changes which version members are served:

- `403`: the plugin is member-owned. This call applies to organization-owned plugins.
- `404`: `served_version_id` is not a version of this plugin. Take the ID from `GET /v1/organizations/plugins/{plugin_id}/versions`.
- `409 scan_pending` or `400 scan_failed`: the version is one that members cannot be served.

The scan errors follow from a condition on the call: when content scanning is on, the chosen version must be one members can be served. Mapping each response to its own message tells staff whether ownership, the ID or the scan caused the refusal.